# How to Adapt a Headless Claude Code Integration to 2.1.219

These steps suit a program that runs Claude Code headless and reads its stream-json output. Each one relies on an addition in Claude Code 2.1.219 (July 24, 2026), so confirm the installed version first:

```bash
claude --version
```

**1. Check the init event for skipped MCP servers.** The release added `mcp_server_errors` to the headless stream-json init event. That field listed the `--mcp-config` entries that config validation had skipped. Read it at startup so that a dropped server does not go unnoticed. Terminal runs received a printed startup warning for the same situation.

**2. Turn on forwarding to see nested subagents.** Subagents spawned at depth 2 or deeper started appearing in stream-json when `--forward-subagent-text` was set. Their key was the `tool_use` id of the Agent call that spawned them, so group the forwarded output by that id.

**3. React to new working directories.** The `DirectoryAdded` hook arrived in this version. It fired after a new working directory was registered mid-session, either by the `/add-dir` command or by the SDK `register_repo_root` control request. Use it when your tooling must act once a directory has joined a running session.

**4. Record the model change.** Claude Opus 5, with the model ID `claude-opus-5`, was added and became the default Opus model in 2.1.219. It was listed with a 1M context window and with fast mode at $10/$50 per Mtok (million tokens). Update any list of expected model IDs that your program keeps.